Learning Output Style is a plugin for Claude Code, listed in the plugin marketplace on claude.com. It provides an interactive learning mode in which the user is asked for meaningful code contributions at decision points during a coding session. The marketplace listing describes the plugin as one that "mimics the unshipped Learning output style."